The `<static_context>...</static_context>` tag pair is reserved for company and product knowledge in Anthropic's Python Acme Insurance prompt for the Claude API. It encloses constants such as `STATIC_CAR_INSURANCE` and `STATIC_ELECTRIC_CAR_INSURANCE`. The other parts are marked differently. The sample dialogues in `EXAMPLES` use numbered tags such as `<example 1>` and `</example 1>`. The rules in `ADDITIONAL_GUARDRAILS` carry no tags and start with an introductory line:

```text
Please adhere to the following guardrails:
1. Only provide information about insurance types listed in our offerings.
```